**I use Phished already. Am I right that its Claude connector is only for looking things up, and that I'd still make changes in Phished itself?**

No, the connector is meant for control. The Phished MCP server lets you connect Claude directly to your Phished tenant and control it. According to Phished's listing in the Claude Marketplace, the server gives you access to all endpoints in the Phished API, which lets you "basically control Phished directly from your local Claude instance." The listed tools make changes too: create-department and create-landing-page add items to a tenant, while delete-department and delete-landing-page remove them. The claim of full API coverage is Phished's own description of its server.